A long prompt for a warranty-claims bot mixes instructions, policy text, greetings and capitalized warnings. Amara, who is retiring that bot into her company's main agent, has to decide where each sentence ends up.

Anthropic's single-agent-loop-kit, in its step for folding a subagent into the main agent, has her read the prompt line by line and send each line to one of five places:

- Procedure and domain knowledge go to the skill body.
- Hard limits ("never do X unless Y", policy checks, approval rules) go into the tool, where they are enforced.
- Facts and reference material go to a reference file inside the skill, or to a lookup tool if they are large or change often.
- Persona, tone and greetings are deleted, because the main system prompt owns the voice.
- Instructions written for an older model (shouting, "think step by step", reminders to use tools) are deleted.